Hold off on linking an AWS account, Google Cloud project, or Azure subscription in Anthropic's Verification Portal if special retention terms are involved, and reach your account team first. This covers accounts with an existing data retention exemption and accounts already under zero data retention (ZDR). It also covers companies that offer their end customers ZDR, which need a plan for separating eligible traffic ahead of their first link.